`name`, `description` and `parameters` are fully supported in tool definitions (`tools[n].function`) sent through Claude's OpenAI SDK compatibility layer. The fourth field, `strict`, is ignored, so the tool use JSON is not guaranteed to follow the supplied schema. Developers who need strict schema validation should use structured outputs with the native Claude API. Entries in the `functions` field follow identical rules, though OpenAI has deprecated `functions` and recommends `tools` in its place.